Claude supports legal research by quickly analyzing large volumes of case law, statutes, and legal commentary. From that material it can identify relevant precedents, extract key legal principles, and summarize complex legal arguments. Research moves significantly faster as a result, and legal professionals can put their attention on higher-level analysis and on developing strategy. Wanting this speedup is one indicator for using Claude in legal summarization.